**Q:** I'm new to the privacy-legal plugin in claude-for-legal. What does the first letter that the dsar-response skill drafts actually say to the person who wrote in?

**A:** That first letter is the acknowledgment of a Data Subject Access Request (DSAR) or similar request. In Anthropic's dsar-response skill, the template opens by confirming the type of request (access, deletion, portability or correction) and the date it was received. Under "Your request, as we understand it:" it restates the request in one sentence. It then gives a target date for the substantive response. That date can be no later than the statutory deadline of the applicable legal regime, and if the team's internal SLA (its own response-time commitment) is tighter, the letter uses the SLA date instead.